Kenji's company uses Claude Platform on AWS. A colleague shared a command for removing an unused trace endpoint, but it points at `api.anthropic.com` with a bearer API key, and Kenji works with AWS credentials instead.

On Claude Platform on AWS, the beta Delete a Telemetry Destination call goes to a regional AWS host and is signed with AWS SigV4:

```bash
curl https://aws-external-anthropic.$AWS_REGION.api.aws/v1/organizations/telemetry_destinations/$DESTINATION_ID \
    -X DELETE \
    -H 'anthropic-version: 2026-10-21' \
    --aws-sigv4 "aws:amz:$AWS_REGION:aws-external-anthropic" \
    --user "$AWS_ACCESS_KEY_ID:$AWS_SECRET_ACCESS_KEY" \
    -H "x-amz-security-token: $AWS_SESSION_TOKEN" \
    -H "anthropic-workspace-id: $ANTHROPIC_AWS_WORKSPACE_ID"
```

Curl signs the request using his access key and secret passed through `--user`. The session token travels in `x-amz-security-token`, and his workspace ID in `anthropic-workspace-id`. `DESTINATION_ID` is the `tdst_...` ID of the destination. Once deleted, it stops receiving spans and can't be read, listed, or restored.